Per-turn reminders in a Claude API tool loop come in two cache-safe forms. With the beta `mid-conversation-system-clear-at-2026-08-21`, a new `role: "system"` message with `clear_at` follows each `tool_result` message. Without the beta, a `text` block follows the `tool_result` blocks in the same user message. Both forms keep earlier copies. Claude Sonnet 5.5 can ignore either one when it is sent after every tool result, so avoid that cadence there.

```json
// With the beta
{"role": "user", "content": [{"type": "tool_result", ...}]},
{"role": "system", "content": "Stay within the task scope.", "clear_at": "next_user_message"}

// Without the beta
{"role": "user", "content": [
  {"type": "tool_result", ...},
  {"type": "text", "text": "Stay within the task scope."}
]}
```